**Q: Can a Claude Tag credential point at literally any hostname?**

No. When you add a credential to a Bundle with `POST /v1/organizations/claude_tag/bundles/{bundle_id}/credentials` in the beta Claude Tag API, `allowed_hosts` lists the hosts that the secret is sent to: 1 to 100 entries, each a hostname or `*.` followed by a domain. Certain hosts are off limits to every credential. If the request includes a host that no credential may reach, the endpoint returns HTTP 400 with `credential_host_not_allowed` in `error.details.error_code`. Don't confuse it with `credential_host_restricted`, a separate 400 code that comes from a network rule of your own organization.